**A conversation about picking the cheapest Claude configuration**

*Junior engineer:* My plan is to choose a model at default effort, lock it in, and then turn effort down until the eval score drops.

*Senior engineer:* That procedure has a blind spot. The cheapest setup is frequently a stronger Claude model at lower effort, and you will never see that cell if the model was fixed at default effort first.

*Junior:* How can a stronger model be cheaper?

*Senior:* It tends to spend fewer tokens on the same task, so it can win on cost as well as score. The direction has been measured, but the size is not fixed. The measurements were at list prices on ordinary-sized tasks and depend on the benchmark, so our own eval has to confirm it.

*Junior:* Then I should run every model at every effort.

*Senior:* A full factorial grid would find it, but only by paying for all the cells, and most of them are in the expensive corner. Treat model × effort as one surface and use a staircase walk, a monotone path along the boundary of acceptable quality.

*Junior:* Can I assume each tier costs more than the one beneath it?

*Senior:* No. Measured cost bands overlap across tiers at times. What held in every row of both programs studied is that, for one tier, cost goes up with effort.

*Junior:* And quality goes up with effort too?

*Senior:* Only weakly, so the walk never leans on it. In one measured model family, high effort came in below low effort on single-run screens. That was a tie inside the measured noise band of about ±6, and it took 1.7× the tokens.